**Copy-then-edit patterns on Claude API messages behave differently in Go v2**

Consider Go code that copies a turn from stored history, replaces the copy's content for one request, and expects the stored turn to stay intact. That held in v1 of the Claude API Go SDK, since setting `duplicate.Content` touched only the copy. In v2 (API version `2026-10-21`) the edit is written as `duplicate.OfUser.Content`, and it changes the stored turn as well. Review such code during the upgrade, because a copied `MessageParam` points to the same message as the value it was copied from.